**The last check after retiring an old key**

Lucía is finishing a change ticket. She has revoked the previous credential of the proxy that serves her team's Claude Code sessions, and the ticket asks how she verified that the service is healthy again.

For Claude Code's self-hosted Agent Proxy, the final step of an Agent Proxy key replacement is a readiness check. On the proxy's machine, Lucía requests the `/readyz` endpoint and checks that the status code settles on `200`:

```bash
curl -s -o /dev/null -w '%{http_code}\n' http://127.0.0.1:8081/readyz
```

On a VM, a brief 503 can show up first while the proxy switches to the new key.

Kubernetes offers an alternative. When the proxy's pods use `/readyz` as their readiness probe, Lucía can list the pods instead. Two minutes after revoking the old key, she checks that each pod is ready.